**Default conventions in MCP tunnel renewal steps**

The renewal conventions set how commands are read when you renew your own server certificate on a Claude Enterprise MCP tunnel, unless a step says otherwise:

- **Helm:** commands use `values.yaml` and the name `mcp-tunnel`.
- **Docker Compose:** commands run in the install's deployment directory.
- **Another install name:** that name takes the place of `mcp-tunnel`.
- **Argo CD or `kubectl apply` (including Kustomize):** use the Helm instructions wherever your tool has none of its own.